**`invalid_tool_input`: is that an HTTP error about my custom tool?**

*I'm writing error handling for programmatic tool calling on the Claude API. I planned to catch `invalid_tool_input` as an HTTP status failure caused by bad arguments to my own tool.*

Both assumptions need correcting. The `invalid_tool_input` error means that invalid parameters were passed to the code execution tool, the tool that runs the code from which Claude calls your tools (version `code_execution_20260120` or later for programmatic calling). It shows up within the response, as the `error_code` value on the `code_execution_tool_result` error block. Your handler should therefore inspect that block in the response content and read its `error_code`.